**Declaring a context window for unrecognized model IDs in Claude Desktop**

When Claude Desktop sends its sessions through an LLM gateway, a session can't ask the provider how large the model's context window really is. It assumes a size from the model ID and the entry that the user picked in the model picker. For an ID that it doesn't recognize, such as a routing alias whose `inferenceModels` entry doesn't set `behavesAs`, the session assumes 200K tokens on the standard entry. It compacts near that size, meaning it summarizes the conversation so far and continues from the summary, even when the provider would accept more.

Some models behind such IDs accept more than 200K tokens without offering a 1M-token window. For those, an administrator declares the real size with the environment variable `CLAUDE_CODE_MAX_CONTEXT_TOKENS`. Its value is the window size counted in tokens, so a 500,000-token window is written as `500000`.

The variable belongs in the `env` block of Claude Code managed settings, and each device needs its own copy of the setting. Because new managed settings can replace Claude Desktop's policy, including the sandbox, the change should follow the "Add a key to Claude Code managed settings" procedure.

Its reach is narrow. The variable changes the window only where a session would otherwise assume 200K tokens for an ID it doesn't recognize. A model that the session recognizes, or an entry that already gives a 1M-token window, keeps the window it had.